A request that one Claude model turns down is often still answerable: a different model can usually handle it. Acting on that requires a signal that code can test. On the Claude API the signal is the response's stop reason. With the Anthropic Python SDK, where `response` is the object returned by `client.messages.create`, the comparison is:

```python
response.stop_reason == "refusal"
```

When the comparison is true, the model declined, and the application can send the request to another model.